Deleting a leaked key does not always shut an intruder out of a Claude Console organization. Someone who has already used the key to invite themselves as an admin through the Admin API isn't removed when the key goes away. This scenario is possible with a Console Admin API key when the Security setting **Allow API keys to perform sensitive actions**, the exception to the default block on such requests, is turned on.